**Q: Someone on our team typed a new approved use case straight into the registry without doing an impact assessment. I assume the policy sweep skips it, since there's no assessment to read?**

That assumption is mistaken. The `policy-monitor` skill in the ai-governance-legal plugin (anthropics/claude-for-legal) treats use case registry updates as something a sweep reads in their own right. The registry is the list of approved, conditional and never use cases kept in the plugin's CLAUDE.md. If entries were added to it directly since the last sweep, rather than through an AI Impact Assessment (AIA), the skill tells Claude to check whether the AI policy reflects those approved categories.